Deletions need the user's approval, while the rest of the work is done by an AI agent over MCP. That is the split described by one Claude marketplace plugin that offers hosting, Postgres databases, file storage and transactional email for apps built with Claude Code, Cursor or any AI agent. The plugin is CMO Studio, and this division of roles is its listing's own description.